**Fitting an eval runner into an existing repository**

Suppose two teams each need to measure a Claude-powered feature. One keeps its tooling as Click CLIs in a `scripts/` directory, and the other does everything through pytest. Their eval runners should look different: the first team writes another Click CLI and the second writes a pytest test. The runner follows the codebase's idiom and stays simple.

Whatever its form, the job has the same five parts. The runner loads the inputs, runs the app against each one, grades each output, saves per-case results to disk and prints a summary line. That line pairs the headline score with a confidence interval, so a reader can tell a real movement from noise.

Where the results go depends on what already exists. A team starting fresh writes to this default location, where `<flow>` is the directory for the flow under evaluation:

```
.claude/hillclimb/<flow>/baseline/
```

If a hillclimb loop is run later, it adds `v1/`, `v2/` and further siblings under the same parent. A team that already has a results layout it likes can keep it, on one condition: each case must carry the full transcript, `usage`, cost and grade, all taken from the same model call.

The timing of writes is the same for both teams. Each result row is written at the moment its case completes. A runner that collects rows in memory and saves them in one batch at the end loses every finished case if it crashes partway through.